**Who maintains the Claude Code code intelligence plugins**

Anthropic is the maintainer of the language server plugins for TypeScript and JavaScript, Swift, Rust, Ruby, Python, PHP, Lua, Kotlin, Java, Go, C# and C/C++. The plugin for Liquid is different: it appears in the official marketplace, but Shopify looks after it. That plugin is `liquid-lsp`, and before installing it in Claude Code you need the `shopify` binary that the Shopify CLI provides.